**A startup warning about subagent descriptions in Claude Code**

If Claude Code warns you at startup about subagent descriptions, your subagents are all still loaded and available. The message means that the `description` fields of your subagents, leaving aside the built-in ones, add up to too much text. Claude reads those fields to decide when to delegate, and they consume context. Trim them, shifting longer instructions into the system prompts. The threshold that triggers the warning is 15,000 tokens of combined descriptions.